**Checking input size ahead of a Claude request in C#**

Imagine a C# tool that lets users paste in text of any length and wants to display its size in tokens before anything is submitted to Claude for a reply. The Claude API C# SDK handles this case with a dedicated call. Wrap the text in a `UserMessageParam`, state the target model, and await `client.Messages.CountTokens`; the figure comes back as `InputTokens` on a `MessageTokensCount`.

```csharp
MessageTokensCount count = await client.Messages.CountTokens(new MessageCountTokensParams {
    Model = "claude-opus-5-6",
    Messages = [new UserMessageParam { Content = pastedText }],
});
long size = count.InputTokens;
Console.WriteLine($"{size} input tokens");
```

Here `client` is an `AnthropicClient` and `pastedText` is a `string`.